**Computer use: which cache level screenshots touch**

Computer use has an image-related caching consideration on the Claude API: the presence of screenshots affects the messages cache. This matches the general prompt caching rule that toggling images between present and absent invalidates the messages cache. In the prefix hierarchy `tools` → `system` → `messages`, a change invalidates its own level and whatever follows it, and messages is the final level. The tools and system levels come earlier, so a change in image presence does not reach them. The computer use toolset's own definition is cached by placing `cache_control` on the toolset entry.